"Read all Skill directory content" is step one of the eight steps in the enterprise review checklist for Agent Skills. It covers `SKILL.md`, each markdown file that is referenced, and whatever scripts or resources are bundled with the Skill. The checklist is completed before deployment for any Skill, whether a third party supplied it or an internal contributor wrote it.